**Q: So when a supplier's bid comes in, Claude for Manufacturing stores a copy of their PDF on the Open work page, correct?**

Not the PDF, and not the supplier's email either. The supplier-quote-request skill saves each bid ingested at step 11 as a structured record, defined in `shared/contracts/supplier-bid.md`, on the Open work page at this path:

```
sourcing/<event-id>/<supplier-slug>.bid.txt
```

The original does not need copying because the record's `source_ref` already points back to it. The Response cell in the event's tracking table points to the saved path, as in the skill's example: `bid 2026-10-22, sourcing/SRC-2026-10-14-PN-4471-B-BO/example-finishing.bid.txt`.